Amara rents out kayaks on a lake. Her customers fill in a form, but she wants their reservations to still be there when they come back next week, and she wants them able to change a date themselves.

The Macaly Cloud plugin for Claude addresses this with a persistent database, meaning one that keeps its contents over time. It stores and manages data such as customer records, form submissions, bookings and inventory. Amara's renters, their forms, their reservations and her stock of boats fit those four categories. Apps built with Macaly Cloud can also have user accounts and sign-in, let people submit and update information, and keep that data available across visits. She can ask Claude to add accounts and a database, so that a renter signs in, finds the earlier booking and updates it.